**The authentication history page in the Claude Console**

The authentication history page, at `platform.claude.com/keys/workload-identity?tab=history` in the Claude Console, shows the deny reason for a failed Workload Identity Federation exchange, where a workload trades an identity token for Claude API access. It is needed because the exchange can fail with an opaque response: status `401`, error `authentication_error`, message `Authentication failed`. After receiving that response, check this page to learn why the exchange was denied.